**Counting failed sandbox runs for a dashboard**

*I'd like a metric for how often code that Claude runs ends in failure. Right now I search Claude's reply for words like "error." Is there something better?*

There is a dedicated field. When Claude runs code with the Claude API's code execution tool, the output can come back in a `bash_code_execution_tool_result` block, and that block's `return_code` tells you whether the code succeeded or failed. Loop over the response, pick out the blocks of that type, and base the metric on `return_code`. The `text` blocks that you are searching now are Claude's explanation, interleaved with the tool blocks, so they are the wrong place for this check.